**`key_name` for Google Cloud KMS external keys**

With `"type": "gcp"`, the `key_name` field of `provider_config` takes the full resource name of a Google Cloud KMS key. That value starts with `projects/` and includes the location, key ring, and key. This Python SDK call to the Claude Platform Admin API registers the key as an external key for a customer-managed encryption key (CMEK) setup.

```python
client = anthropic.Anthropic()

external_key = client.organization.external_keys.create(
    display_name="<friendly-name>",
    geo="us",
    provider_config={
        "type": "gcp",
        "key_name": "projects/<project-id>/locations/<region>/keyRings/<keyring-name>/cryptoKeys/<key-name>",
    },
)
```